Three colleagues at a seed and garden catalog have proofread the ticket sorting prompt, and all agree that it reads clearly. The developer takes that as approval to connect it to the live inbox.

Proofreading says little about results. How well a Claude ticket routing prompt works is hard to know without deploying it in a test production setting and running evaluations, and prompts often need testing and optimization before they are production ready. Readiness is judged against success criteria and thresholds that were established earlier.

For the catalog, that means wrapping the Claude API call to Claude Haiku 5.5 (`claude-haiku-5-5`) in a function, running prepared test cases through it, and comparing the outcome with the agreed targets. Anthropic's example thresholds are 95 percent accuracy out of 100 tests and a 50 percent average reduction in cost per classification, across 100 tests, from the current routing method.